**Q: We keep our customer-managed key for Anthropic on GCP. I assume I have to put the Workspace's `compartment_id` in the key configuration, as our AWS team does?**

No. On GCP and Azure, Anthropic enforces the compartment binding automatically, so your key configuration does not need to reference the value. The `compartment_id`, which the `anthropic_workspaces` data source of the Anthropic Terraform provider returns for each Workspace, identifies that Workspace's encryption compartment. Your AWS colleagues use it for a specific case: when they configure an AWS KMS customer-managed encryption key (CMEK) that isn't bound to a user profile, they reference `compartment_id` in the KMS key-policy condition so that the key is scoped to that compartment.